**Can someone walk me through the fields of one desktop call from Claude? I want to know which ones my router should key on.**

With the `computer_toolset_20260801` toolset on the Claude Messages API, each action arrives as its own `tool_use` block:

```json
{
  "type": "tool_use",
  "id": "toolu_01WkoTUvSHDzTBu2xnGk8Ep8",
  "name": "left_click",
  "toolset_name": "computer",
  "input": { "coordinate": [512, 742] }
}
```

`name` identifies the member tool, meaning the individual action, here a left click. `toolset_name` is `"computer"`, marking the toolset that the member belongs to. `input` holds that action's arguments, and `id` is the value your `tool_result` later cites as `tool_use_id`. Route on the pair of `name` and `toolset_name` together, then hand `input` to the handler you selected.